**Q: I'm building the UI for Claude's clarifying questions with the Claude Agent SDK. What shape of data will my callback get?**

When Claude calls the `AskUserQuestion` tool, the input passed to your `canUseTool` callback (`can_use_tool` in Python) holds a `questions` array. Every entry has four fields: `question` is the full text to display, `header` is a short label, `options` lists the choices, and `multiSelect` says whether several choices may be picked. For example:

```json
{
  "questions": [
    {
      "question": "How should I format the output?",
      "header": "Format",
      "options": [
        { "label": "Summary", "description": "Brief overview of key points" },
        { "label": "Detailed", "description": "Full explanation with examples" }
      ],
      "multiSelect": false
    }
  ]
}
```

The array can hold more than one question, so iterate over it.